**Q: With hundreds of thousands of messages an hour, how did BrainLogic keep Zapia's model costs under control?**

It relied mainly on small models. Zapia, BrainLogic's AI assistant for Latin American consumers, used Claude Haiku for most of its traffic, which gave quick responses while controlling costs. Anthropic's case study describes Claude Haiku as the smallest and fastest model in the Claude family. BrainLogic CTO Nicolás Loeff gave the proportion: "The smaller models like Haiku handle almost 99% of the traffic." He added that this took deliberate effort, saying, "We spend a lot of energy trying to handle as much traffic as possible in each layer to control costs."